**Q: My team is running a research effort, not shipping code. I assumed the Project Artifact plugin was only for software repos. Is that right?**

No. The Project Artifact plugin, which builds a tabbed project status page and publishes it as a claude.ai artifact, is designed for migrations, launches, research efforts, and any initiative with multiple workstreams tracked over time. Research is named among its intended uses.

Software projects driven by pull requests do get extra handling, such as automatic sequencing of pull requests and live PR status. The plugin's stated scope is wider than that: several workstreams whose progress you follow over time.